**`Invalid API key` and `Not logged in` from the header check**

`Invalid API key` and `Not logged in` can both come from Claude Code's request header check, which catches characters that HTTP headers can't carry. A bad `ANTHROPIC_API_KEY` is reported as `Invalid API key`, followed by the same kind of trailing description the other invalid header messages use. A bad credential saved by `/login` is reported as `Not logged in`. In that second case, run `/login` to save a fresh credential.